Claude for Outlook, Anthropic's add-in for the Outlook inbox and calendar, has current limitations that make several uses inadvisable. It is not recommended for client-facing or counterparty correspondence unless the user reads the draft first. It should not replace the user's judgment on which emails matter or how to handle a relationship. Using it on mailboxes that contain privileged or regulated data is also not recommended without appropriate organizational controls.